Mei is a freelance designer who belongs to two clients' workspaces, and both have Claude. She keeps a sticky note of shortcuts copied from the first client, and she isn't sure that all of them apply at the second.

Claude Tag can give her the list for each one. Its commands are exact `!` words sent right after an @-mention, and one of them lists the rest:

```text
@Claude !help
```

Claude replies with the commands it understands in the workspace where the message was sent. The list can differ by workspace, since a command can be enabled for some workspaces and not others. Mei should therefore run `!help` in each workspace instead of relying on one note. She sends it alone, because extra words after `!help` make the message an ordinary prompt.